**Q: Export events in the Compliance API: where did the file go? And what does `unspecified` mean?**

Read `export_destination` on the `claude_artifact_exported` activity from `GET /v1/compliance/activities`. It names where the export went, with these values:

- `device`
- `google_drive`
- `notion`
- `unspecified`

`unspecified` has a particular meaning here. It marks a Claude Docs document that was served as a file or as Markdown to copy, and that content may never have been saved anywhere. Don't count such a record as proof that a saved copy exists.

The field is always present on export activities. New values may be added over time, so give any code that switches on the destination a fallback branch for values outside these four.